Volunteer shifts at a food bank always have a name, a start and an end. Only some have an invite list or repeat weekly. The developer wants Claude to know which details are mandatory without maintaining a separate list.

With `@beta_tool` in the Claude Python SDK, which derives a tool's input schema from the signature for the beta tool runner, the function itself expresses this. In the calendar tool below, `title`, `start` and `end` are required strings, while the optional `attendees` and `recurrence` default to `None`. Details that types cannot carry, such as ISO 8601 times and the `frequency` and `count` keys, go under `Args:` in the docstring.

```python
@beta_tool
def create_calendar_event(
    title: str,
    start: str,
    end: str,
    attendees: list[str] | None = None,
    recurrence: dict | None = None,
) -> str:
    """Create a calendar event with attendees and optional recurrence.

    Args:
        title: Event title.
        start: Start time in ISO 8601 format.
        end: End time in ISO 8601 format.
        attendees: Email addresses to invite.
        recurrence: Dict with 'frequency' (daily, weekly, monthly) and 'count'.
    """
    return json.dumps({"event_id": "evt_123", "status": "created", "title": title})
```